**Q: Our finance team wants Zoom invoices pulled automatically. Which classic OAuth scope is tied to the invoice APIs?**

The scope is `billing:master`. The Zoom plugin's classic OAuth scopes reference, in Anthropic's knowledge-work-plugins repository, associates it with "List billing invoices", "Get invoice details", "Download an invoice file" and "Download an invoice file (v2)".

For sub accounts, `billing:master` also lists four APIs that generate, list, download and delete sub accounts' billing invoice reports. Beyond invoices, it covers "Get billing information", "Update billing information" and "List upcoming renewal accounts". Note that the scope includes update and delete APIs as well as the ones that retrieve data.